The realistic distribution check, one of the per-case checks in Claude Platform's eval health checklist, asks whether an evaluation suite (an eval) resembles the traffic an application actually receives. The method is small: take a handful of cases and set them beside real production requests. Where the two obviously diverge, the difference is named up front, which lets anyone reading the scores calibrate how far the results transfer to production use of the Claude API.